**Q: If Terraform destroys my Claude skill, do the older published versions stick around?**

No. Destroying an `anthropic_beta_skill` resource in the Anthropic Terraform provider deletes every published version of the skill, not only the newest one. The same is true when Terraform replaces the resource, which happens if you change its `display_name` or change the `name` in `SKILL.md` together with the skill's directory.

An ordinary file edit doesn't carry this consequence, because changing a file publishes a new version instead of replacing the skill. The resource's `deletion_protection` boolean, which defaults to `true`, makes Terraform refuse both destroy and replace until you set it to `false` and apply that change first.